**Host side and sandbox side of a per-session setup**

Handling a session and claiming work happen in different places when a spawn script launches self-hosted Claude Managed Agents (beta) sandboxes. Inside the sandbox, a process finds out which session it serves by reading environment variables, works on that session alone and quits afterward. That process is `ant beta:worker run`, set as the image's entrypoint. Outside, on the host, another process claims the work and calls the spawn script. That one is started with `ant beta:worker poll --on-work`.

```dockerfile
ENTRYPOINT ["ant", "beta:worker", "run"]
```